**Daily use doesn't keep a Claude Code login alive**

However often you work in Claude Code, a stored claude.ai login keeps its end date. The deadline to watch is the earlier of the two dates in the `Sign-in` line that `claude auth status --text` prints on v2.1.318 or later. Wording such as `may have ended` or `any day now` in that line means there is no time left to wait. In either case the remedy is a fresh browser sign-in, started with `claude auth login` in the shell or `/login` inside Claude Code.